**Why Claude Desktop downloaded Python and packages again**

Fresh downloads of Python and of packages after the 2026-11-24 update were expected in Claude Desktop. Version v7.37095.0 changed the storage place for these files to Claude's data folder, so Python desktop extensions needed them fetched once more. Network access matters here: without a reachable package index or Python downloads, installing, reinstalling or starting a Python desktop extension can fail on that computer until access is available.